**Q: New to this, so sorry if it's obvious. If I copy the iOS settings from the Zoom Meeting SDK React Native sample, I should still check them against whatever React Native version my app runs, shouldn't I?**

Yes, you should. The partner-built Zoom plugin in the anthropics/knowledge-work-plugins repository gives that advice in its iOS setup notes for the Meeting SDK React Native wrapper: "Confirm iOS deployment target and Podfile settings against your RN version." RN there stands for React Native. Two items need checking, the iOS deployment target and the settings in your Podfile, and the reference point for both is the React Native version your own project uses. The notes don't name a specific deployment target or React Native version, so you have to make the comparison for your app.